Creating a Postman workspace and updating one are the two workspace actions with a named tool in the Claude marketplace listing for Postman. Creation corresponds to `createWorkspace`, and updating corresponds to `updateWorkspace`. Both appear in the tool list of the Postman connector, alongside its tools for Postman collections, folders, requests, responses and environments.